# Test plan: fixtures for code that parses advisor blocks

Any parser for Claude Messages API responses that use the advisor tool (beta, header `advisor-tool-2026-03-01`) meets a small set of block shapes. The tool lets an executor model ask an advisor model for guidance mid-generation. These fixtures cover successful calls.

**Fixture 1, the call.** It comes first in the pair of blocks that a consultation adds to the assistant's `content`. Assert that an empty `input` is accepted, because it is never populated: the executor cannot send anything through it, and the server builds the advisor's view from the transcript.

```json
{"type": "server_tool_use", "id": "srvtoolu_abc123", "name": "advisor", "input": {}}
```

**Fixture 2, plaintext advice**, as `claude-opus-4-8` returns it. Assert that the parser reads `content.text`.

```json
{"type": "advisor_tool_result", "tool_use_id": "srvtoolu_abc123",
 "content": {"type": "advisor_result", "text": "..."}}
```

**Fixture 3, encrypted advice**, as `claude-opus-5-6` returns it. Assert that the parser does not look for `text`.

```json
{"type": "advisor_tool_result", "tool_use_id": "srvtoolu_abc123",
 "content": {"type": "advisor_redacted_result", "encrypted_content": "..."}}
```

**Round-trip test.** Store fixtures 2 and 3 in the conversation history, build the next request, and check that both blocks are identical to the originals. Either variant goes back unchanged, and the server decrypts the encrypted one for the executor.

**Stop-reason variations.** Copy fixtures 2 and 3 and add `stop_reason` to the result variant, once as `"end_turn"` and once as `"max_tokens"`, the value reported when the advisor reached its cap. Keep the originals too, since the field is absent unless the tool definition sets `max_tokens`. Those two values are the typical ones, but the field shares its values with the top-level Messages API `stop_reason`, so the parser should tolerate others.